**One call, two token figures**

To set a conversation's present size beside its original size under threshold compaction (Claude API, beta), a Python program needs a single request to `client.beta.messages.count_tokens`. That request passes the compaction beta and edit, and it triggers no new summary. The present size is read from `input_tokens`, and the original from `context_management.original_input_tokens`.

```python
client = anthropic.Anthropic()
messages = [{"role": "user", "content": "Help me plan a data pipeline"}]
counts = client.beta.messages.count_tokens(
    betas=["compact-2026-01-12"],
    model="claude-opus-5-6",
    messages=messages,
    context_management={"edits": [{"type": "compact_20260112"}]},
)
print(counts.input_tokens, counts.context_management.original_input_tokens)
```